**A notification that someone else invited a person to your artifact**

If you own a Claude artifact and learn that a person you didn't invite has been invited, one of your editors may have done it. On Team and Enterprise plans, the ability to edit an artifact carries the ability to invite others, even for an editor from outside the organization. Claude notifies you, the owner, about those invitations and about changes others make to an invited person's access. This is part of the beta email invitation feature.